**`jsonl` and auto-pagination in `ant` scripts**

`--format jsonl` is the setting for scripts that parse list output from `ant`, the Claude API's CLI. Each item in the list becomes a single line of JSON, so `head` and `grep` hand back whole items instead of fragments. The script needs no paging loop, because list commands paginate automatically.

```bash
ant models list --format jsonl | head -n 3
```

The three lines printed here are three complete model items.